# `/compact` and `/clear` in Claude Code

`/compact` and `/clear` are the two Claude Code commands for a session that has run out of context mid-task. `/compact` summarizes the earlier conversation to free up space. `/clear` starts fresh, while keeping settings and CLAUDE.md (the project file with build commands, architecture, and conventions) loaded. For a long task, break the work into steps and run `/clear` between phases.